**Different skills for different subdirectories**

The `.claude/skills/` folder in each subdirectory can hold its own Claude Code skills, independent of what its neighbors define. In a monorepo, `packages/api/.claude/skills/` might contain api-testing, and `packages/web/.claude/skills/` might contain component-patterns, which describes the frontend's component conventions. Claude can load api-testing when it works on a file in `packages/api/`, and it can load component-patterns when the file is in `packages/web/`.